**Timeline: from a new strategy period to full results in TRES Finance**

This sequence follows the tres-cost-basis skill of the TRES Finance plugin for Claude Code through a request to add a strategy period, meaning a date range with its own costing method, and then view updated cost basis.

**Before the change.** Claude fetches the existing periods with the `getCostBasisStrategyByDate` query. The update mutation replaces ALL periods, so reading them first guards against accidental overwriting.

**The change.** After the user confirms, Claude calls `updateCostBasisStrategyByDate(defaultStrategy: CostBasisStrategy!, strategyPeriods: [CBStrategyPeriodInput]!)`. Every period carries a `startDate`, an `endDate` and a `strategy`, with timestamps written like "2024-01-01T00:00:00Z". The mutation answers with `success` and `message`.

**The trigger.** If the user wants a recalculation, Claude runs `triggerCostBasis(assetClassIds: [Int])`, which starts or restarts the calculation and returns `success`. A null or omitted `assetClassIds` recalculates everything, while an array of asset class IDs limits the run to those assets. A strategy must be defined before this step.

**The wait.** Following `success: true`, Claude checks the `costBasisGetStatus` query roughly every 10 seconds. The user sees a brief wait message during `IN_PROGRESS`, and results and report downloads are held back until `DONE`. The skill puts the typical duration at 10–60 seconds for small organizations and says large ones can take minutes.

**The results.** Claude queries `assetBalance` with `{"limit": 50, "offset": 0}`. If `totalCount` exceeds 50, it adds 50 to `offset` and fetches again until nothing remains.